Investigating possible misuse, or working out what your application has been sending to Claude, is easier with a history of prompts and completions. For Claude Models on Google Cloud (Google managed), Anthropic advises that this history reach back at least 30 days. That figure is a recommended minimum. The history comes from logs produced by the request-response logging service in Google Cloud's Agent Platform.